**Getting a multi-file Artifact version as a ZIP archive**

A ZIP archive holding all the files of an Artifact version is available from Anthropic's Compliance API under two conditions. The version must have more than one file, and it must not belong to a Claude Doc (`artifact_type` of `claude_docs`) or a Claude Sheet (`artifact_type` of `claude_sheets`). The setting that requests the archive is `multi_file_format=zip`, used with the Download Code Artifact Version Content endpoint:

```
GET /v1/compliance/apps/code/artifacts/{artifact_id}/versions/{version_id}
```